The Zoom plugin's Cobrowse SDK get-started guide lists three next steps after its basic integration of collaborative browsing on a website. They are configuring privacy masking, setting up annotations, and implementing Bring Your Own PIN. Each one links to an anchor in a companion file: `features.md#masking`, `features.md#annotations` and `features.md#byop`. The plugin is in Anthropic's knowledge-work-plugins repository under `partner-built/zoom-plugin`.